Example uses of the text editor tool, the Claude API tool for viewing and modifying text files, fall under four headings. Debugging covers finding and fixing bugs, from syntax errors to logic issues. Refactoring means targeted edits that improve structure, readability and performance. Documentation generation adds docstrings, comments or README files to a code base. Test creation produces unit tests based on Claude's analysis of the implementation. The four are examples of when to use the tool.